srt-proxy, Anthropic's Sandbox Runtime proxy, checks addresses before dialling an allowed hostname. It resolves the name once and drops loopback, link-local and metadata addresses, the host's own addresses and the private ranges: `10/8`, `172.16/12`, `192.168/16`, `100.64/10` and `fc00::/7`. It then dials the address that passed the check. With `--parent-proxy`, which routes allowed requests through another proxy, that check is the parent's job.